**Why `usage_report` and `cost_report` are missing from the Claude SDKs**

*I've searched my Claude SDK for a method that calls `usage_report` or `cost_report` and found nothing. Do I need a different SDK language?*

Switching languages won't help. The `usage_report` and `cost_report` endpoints are Claude Platform's legacy Usage & Cost Reports, and they are curl-only: the SDKs don't include them. To use them, call the endpoints with curl, and first check that your platform offers them, which the legacy reports page on platform.claude.com lists. Since these reports are legacy, also look at the Usage and Cost Analytics API. It has usage and cost endpoints, uses a beta header, and its documentation includes a migration table from the legacy reports.